Claude 4-series support in Claude Managed Agents (beta) covers six model IDs:

```
claude-opus-4-8
claude-opus-4-7
claude-opus-4-6
claude-opus-4-5-20251101
claude-sonnet-4-6
claude-haiku-4-5-20251001
```

Four of them are Opus models, one is a Sonnet model and one is a Haiku model. The two 4.5 entries, Opus 4.5 and Haiku 4.5, are listed with a date suffix, while the IDs for versions 4.6, 4.7 and 4.8 have none.